Removing entries from a Claude Tag Bundle works, but adding one may be forbidden, for a Claude organization that lacks enablement for running Claude's sessions in the cloud. The Claude Tag API, a beta offered only to Claude Enterprise organizations, can reject the adding request with a `403`, and the error code on that response is `remote_sessions_not_enabled`. This restriction leaves remove-only requests untouched.